`provider` and `providers` are the two arguments that choose an identity when a configuration for Anthropic's Terraform provider acts as more than one on the Claude API. A resource takes the singular `provider`; a module takes the plural `providers` map. Both refer to an aliased provider block, and each identity beyond the first gets a block of its own.

```hcl
provider "anthropic" {
  alias           = "research"
  organization_id = var.research_organization_id
  profile         = "research"
}

module "research" {
  source    = "./modules/research"
  providers = { anthropic = anthropic.research }
}
```